A wildlife center keeps a video session open all day between its office and a field station, with long quiet stretches. The technician who wrote the Windows app wants it never to close for being idle. His attempt to switch on loading of several streams also fails to compile.

Both answers lie in `ZoomVideoSDKSessionContext`, the structure passed to `joinSession` in the Zoom Video SDK for Windows. The field `sessionIdleTimeoutMins`, an `unsigned int`, defaults to 40 minutes, and a value of 0 means the session never times out. The boolean that auto-loads multiple streams is spelled `autoLoadMutliStream`, with "Mutli" rather than "Multi".

```cpp
context.sessionIdleTimeoutMins = 0;
context.autoLoadMutliStream = true;
```

The default, the meaning of 0 and this spelling appear in the Windows API reference of the partner-built Zoom plugin in Anthropic's knowledge-work-plugins repository.